Multimodel strategy means running more than one model inside a single Claude Platform application. The pairing has two sides, a frontier model and a lower-cost model, and the work is arranged so that the lower rate covers most of the billed tokens. Model selection is therefore a choice about combinations as well as about individual models. Anthropic describes two common arrangements: an executor that escalates to an advisor, and an orchestrator that delegates to workers.